A boundary that a user finds in an AI model today can sit somewhere else once models improve, so the edges need repeated testing. The underlying four properties of AI, by contrast, hold their shape, and that shape goes on being useful while models keep changing. Both points come from the final lesson of the AI Capabilities and Limitations course offered by Claude Academy.